**Where do I tell WorkOS to accept Sign in with Claude ID tokens?**

*We route logins through WorkOS with an OIDC connection to Claude. The tokens are signed with ES256 and the connection expects RS256. Which WorkOS screen has the setting?*

Open the OIDC connection in WorkOS and go to its **Advanced settings**. There, set the WorkOS **ID token signing algorithm** to ES256, which matches the default that Anthropic uses for Sign in with Claude (beta). WorkOS describes the option at https://workos.com/docs/integrations/oidc.

The Claude Console has a setting with the same name on your app's **Settings** tab, and the two do different jobs. The WorkOS setting decides what WorkOS accepts, while the Claude Console setting decides how Anthropic signs your ID tokens.